The lists of domains that Claude Code pre-allows or blocks for sandboxed commands can hold more than what was written in them directly. Those lists are `sandbox.network.allowedDomains` and `sandbox.network.deniedDomains`, and Claude Code extends them with domains taken from permission rules. The rules in question are `WebFetch(domain:...)` allow and deny rules, in cases where they apply to the sandbox.